Name badges for a software reseller's internal meetup are printed from Claude Enterprise team rosters, and the draft badges show email addresses where names should be. The developer's stopgap splits each address at the `@` sign.

A member record from the Compliance API's List Compliance Group Members endpoint includes `user_id`, `email`, `created_at` and `updated_at`:

```json
{
  "user_id": "user_01WxYzAbCdEfGhJkMnPqRsTu",
  "email": "priya@example.com",
  "created_at": "2025-06-01T10:00:00Z",
  "updated_at": "2025-06-15T14:30:00Z"
}
```

A member's full name comes from a second lookup in the organization users list, `GET /v1/compliance/organizations/{org_uuid}/users`, whose records include `id` and `full_name`. The badge script can page through that list once, build a table from `id` to `full_name`, and match each member's `user_id` against it. Both endpoints require the `read:compliance_user_data` scope on the Compliance Access Key, so the same key serves both calls.